The Claude Security plugin's CI guide cautions that a scheduled whole-repository scan in GitHub Actions can take hours and cost much more than a pull request review, even on a small repository. If the scan outruns the job's time limit, it leaves no report. Fable, the default model, costs several times as much as Opus for this scan, so the sample workflow sets `model: opus`. The guide says to check the first run's time and cost, and to cut both by lowering `scan_effort` or changing `model`.